The gateway behind a subtitle-localization service keeps an allowlist per cloud, recording which models can condense long chats on their own. Its maintainer has filled in Microsoft Foundry (hosted on Anthropic) and must now add Claude Models on Google Cloud (Google managed).

One allowlist serves both. The feature is threshold compaction, a Messages API beta that summarizes older context at a token threshold, and these two platforms support the same 17 models:

- Claude Fable 5.2, 5.1 and 5
- Claude Mythos 5.2, 5.1 and 5
- Claude Opus 5.6, 5.5, 5, 4.8, 4.7 and 4.6
- Claude Sonnet 5.6, 5.5, 5 and 4.6
- Claude Haiku 5.5

The list must not be reused for Microsoft Foundry (hosted on Azure), which supports only seven models. For allowed models, the gateway adds a `compact_20260112` edit in `context_management.edits` and the beta header `compact-2026-01-12`.